Every morning, a wedding photographer in Tokyo opened Claude looking for a sign that his referrals had won him four months of the Max plan. He was also about to leave for a week of shoots and planned to ignore his inbox. For the Claude 4 Invite Contest, the inbox was the place to watch. Although 10 winners were randomly selected each day from May 27 to June 4, winners were notified by email after the contest period ended. That email carried the instructions for claiming the reward. A winner had to respond with the requested information within 72 hours, so a week away from email could have run past the deadline. Checking his mail at least daily after the contest closed covered that window.